`NO_PROXY` is an environment variable that Claude Code reads for proxy exceptions. It holds a list of domains and IP addresses, and requests to those destinations are issued directly, bypassing the proxy. It complements `HTTP_PROXY` and `HTTPS_PROXY`, which specify the proxy servers for network connections. Set it in the shell before launching `claude`, or under the `env` key of a settings file.